**Link tooltips and the hand pointer in fullscreen**

Link tooltips show a link's address when you hover over it in Claude Code's fullscreen mode. The hand pointer appears over buttons and links, also in fullscreen, in three terminals: Ghostty, kitty and foot. Claude Code 2.1.353 added both on December 18, 2026, and both came with the same exception, which was that third-party providers didn't get them.